The user profile ID, which starts with `uprof_`, is the first of two prerequisites for checking, updating or deleting a Claude Platform user profile. It's the value you stored when you created the profile for an end customer. The second prerequisite is credentials for the organization that created the profile, and the ones to use are those you created it with.